A student building his first Claude Code plugin watches a classmate mistype an argument and then point the shortcut at a file that isn't there. He wants to know what checks he should have written.

The plugin-dev plugin's command-development skill says slash commands should validate inputs and resources before processing. It gives four validation patterns. Argument validation tests whether a typed value is one of the allowed ones, such as dev, staging or prod. File existence checks test whether a given path exists before the command uses it. Plugin resource validation confirms that the plugin's own script and config file are present. Error handling runs a script with a fallback marker such as `BUILD_FAILED` and tells Claude how to respond to success or failure. Each example runs inline bash and then states what to do for each outcome. His classmate's two mistakes correspond to the first two patterns.